**Q: FXMacroData plugin for Claude: which slash commands?**

There are six, each typed with a leading slash:

- `/connection-check` checks the hosted FXMacroData connection and no-key USD catalogue.
- `/currency-context` researches currency history alongside policy, curves, positioning and commodity context.
- `/macro-brief` builds a sourced macro brief from available releases and indicator history.
- `/macro-research` routes a macro research question through available FXMacroData tools with provenance.
- `/pair-brief` gives a macro view of a foreign exchange (FX) pair.
- `/release-context` reviews scheduled macro releases and recent publication or revision changes.

The FXMacroData plugin, listed in the Claude marketplace, also includes a connector and three skills.